"There's no button for it," reports the IT lead of a museum consortium, who is trying to connect the new Claude Console organization to the Claude Enterprise one so that developers can test every Compliance API endpoint.

The control is the **Merge organizations** section, which links the two under a shared parent. To reach it, sign in to claude.ai as the primary owner of the Claude Enterprise organization, open **Organization settings**, and go to the Organization and access page (`https://claude.ai/admin-settings/organization`).

When the section is missing, these conditions are worth checking:

- It appears only when the organization has a parent organization and a verified domain. The **Verify your domain(s)** step of single sign-on (SSO) setup verifies a domain.
- It is hidden if the organization is a hybrid deployment.
- It is hidden if the parent organization is enrolled in Centralized Management.

If the consortium's domain is unverified, completing that step comes first.